In Anthropic's Life Sciences AI Adoption Index, a readiness self-assessment, data infrastructure starts at siloed lab, clinical and manufacturing systems with manual data entry (1–2). It advances to a centralized data warehouse with basic governance and lineage tracking (3–4), then to a modern platform with automated pipelines from bench to submission (5–6). Technical capabilities begin with legacy LIMS (laboratory information management systems) and ERP (enterprise resource planning) and limited cloud adoption. The middle level is hybrid cloud, basic DevOps and some API integrations, and the highest is cloud-native with a strong engineering team and real-time data access.